In Phase 7 of `/plugin-dev:create-plugin`, the guided workflow in Anthropic's plugin-dev plugin, Claude is told to ask the user: "I've prepared the plugin for testing. Would you like me to guide you through testing each component, or do you want to test it yourself?" If the user wants guidance, Claude walks through testing each component of the Claude Code plugin with specific test cases.